# Decision guide: where to put a long job in a Managed Agents session with async tools

Async tools let a Claude Managed Agents agent keep working while its tool calls run. A session has them only if it was created with `async_tools={"type": "enabled"}` on a supported model and platform. They don't lift the time limit on any call, so a 20-minute data import still needs the right home.

| Where the job runs | Limit | Fits 20 minutes? |
|---|---|---|
| A `bash` call | About 5 minutes | No |
| A custom tool served by `EnvironmentWorker` or the session tool runner | 325 seconds | No |
| A custom tool that your own code answers with neither helper | None | Yes |

**Backgrounding the job from `bash` is unreliable.** In a cloud environment, a process left in the background doesn't keep the session `running`. It can survive an interrupt, and it can stop once the sandbox has had no calls for a few minutes.

**Splitting the job into short `bash` calls has its own catches.** Scripts, which the agent starts and which make tool calls, all use their thread's single shell, so one call can wait for the running one to end. The working directory and environment variables can persist between calls and even between scripts, but the shell can restart at any time. Make each step set up what it needs.

**Cost also favors the third row.** Runtime accrues for as long as the session is `running`, even when the agent does nothing except wait for a script or a server-run call. A call that waits on your code accrues no runtime once nothing else runs and the session is idle.

Choose the custom tool answered by your own code for work that exceeds the limits, and keep `bash` for steps that finish well inside 5 minutes.